The Claude Security plugin for Claude Code depends on Git for two of its jobs: change scans, which examine only a set of changes such as a branch's diff, and turning findings into patches. Neither job supports another version control system. A full scan has no such dependency and works in any directory, whether or not it is under version control.